Methodology is seldom the gap on long jobs: given a clear goal, Claude Fable 5.1 can work through very long tasks without much of it. The gap is a turn that sometimes closes with work remaining. Mitigating this on the Claude API takes two system prompt additions, used together. One discourages asking about requested work and leaving stated steps undone, and it is the one to keep if length is tight, since it retains most of the benefit. The other, headed "Delivering work," makes the user's request the deliverable's scope.